Code growing roughly seven times faster than the engineering headcount behind it meant ever more code to maintain, a bad position for a company with endless ideas to ship. The response was to automate maintenance, including Java version migrations, library updates and moves between APIs. Niklas Gustavsson gave this account of Spotify on Office Hours and dated the discovery to 5 or 6 years before the interview.